**Header list for environment delete?**

Writing a typed wrapper around `DELETE /v1/environments/{environment_id}` on the Claude API. Which request headers does it define, what are their types, and are any mandatory?

**Answer:** The beta Delete Environment endpoint defines three headers, and each one is marked optional:

- `anthropic-version` is a string.
- `anthropic-beta` is an array of `AnthropicBeta` values.
- `anthropic-workspace-id` is a string.

Your wrapper can therefore type all three as optional, with the beta header as a list and the other two as plain strings. For typical values, Anthropic's example calls send `anthropic-version: 2026-10-21` and `anthropic-beta: managed-agents-2026-04-01`. The example for Claude Platform on AWS also sets `anthropic-workspace-id`. Credentials travel separately from these three, for instance as an `Authorization: Bearer` header on `api.anthropic.com`.